A contractor building a remote tutoring client needs to sketch what her app does from the moment a tutor begins presenting until the tutor finishes, including a break in the middle.

The Zoom plugin's Windows Video SDK screen share guide lays out a share status flow driven by the `onUserShareStatusChanged` callback. When it reports Start, the app subscribes to the share canvas, the object through which the SDK renders the share into a window. On Pause, the app may optionally show a "paused" UI. On Resume, it re-subscribes if needed. On Stop, it does three things: unsubscribes from the canvas, clears the share window and removes the share from tracking.

The guide's example code handles Stop like this:

```cpp
canvas->unSubscribeWithView(mainShareWindow_);
RemoveSubscription(action);
InvalidateRect(mainShareWindow_, NULL, TRUE);
```

`RemoveSubscription` is the example's own helper for dropping the tracked entry.